**Q: Which Claude model does MagicSchool use for moderation, and what does it look for?**

MagicSchool, a K-12 AI platform, began using Claude Haiku 4.5 as an LLM Judge, which is a large language model prompted to assess a message and decide whether to flag it. The judge has a specific focus: indicators of student self-harm or mental distress. Keanon O'Keefe, MagicSchool's Senior Product Manager for AI Trust, Safety, and Quality, gave the reason for the move. He said the off-the-shelf solutions MagicSchool was using "struggled with the nuance and complex language in these messages."